**Retiring old KMS keys: can the one on our former EFS bucket go on the list?**

*We're tidying unused keys. No workspace points at that S3 bucket anymore, though we still keep it, so I figured scheduling the key's deletion is harmless.*

Take it off the list. With Enterprise Frontier Safeguards (beta), the rule covers the whole time you keep a customer-owned Amazon S3 bucket: don't disable its KMS key, and don't schedule the key's deletion. Either action makes writes to the bucket and reads from it start to fail until the key is restored.

If it has already happened, enable a disabled key again. For a scheduled deletion, cancel it before the waiting period of 7 to 30 days ends, then enable the key.